**Q: Am I stuck paying my main model's rates for the summaries that compaction writes?**

No. SDK-based compaction in the Anthropic Python SDK can hand summary writing to a faster or cheaper model. Add the `model` key to `compaction_control`, the `tool_runner` parameter that replaces conversation history with a summary after a token threshold is exceeded. The Claude Cookbook published November 24, 2025 used Haiku for cost-effective summaries:

```python
compaction_control={
    "enabled": True,
    "model": "claude-haiku-4-5",
}
```

This option is one of the two reasons given for choosing SDK-based compaction, the other being use of an older model. For Opus 4.6 in general, the recommendation is server-side compaction, which requires no SDK-level configuration.